**Start application** is the last of three steps for opening an Enterprise Frontier Safeguards (beta) application from Claude Platform. First, go to https://portal.anthropic.com/programs/efs-application and sign in with your Console account; if you create an account, select **Company or organization**. Second, select the organization that applies. Third, click **Start application** and follow the prompts. An individual account can't apply, and you need the Organization Admin role in the applying organization.